**Q: Any rules on comments in anthropic-sdk-ruby? I tend to write long ones.**

There are two, both in REVIEW.md, the code review instructions of anthropics/anthropic-sdk-ruby (the Anthropic SDK for Ruby). Reviewers report each as Important, in addition to functional bugs.

One concerns content: a comment that restates the code is reported. The other concerns length: a comment that runs past three lines is reported when it sits on a symbol that is not public. The three-line limit is written only for non-public symbols, so that is where your long comments would be flagged for their length. A comment that merely repeats the code is reportable however short it is.